When an RCP (resource control policy) statement denies AWS KMS actions and one of your Claude Platform workspaces relies on a customer-managed encryption key in AWS KMS, the statement's exception has to include `915198916910` as well. Anthropic's calls to that workspace key originate from that account. Don't confuse the workspace key with the one that encrypts data Anthropic writes into your S3 bucket. That job goes to a distinct key, the default encryption key of the bucket in EFS customer-owned storage (Enterprise Frontier Safeguards, beta).